**Which workspace, and which role**

Placing a service account in a workspace means answering two questions in the request body: where it goes and what role it has there. The destination is given as `workspace_id`, the workspace's tagged ID (workspace IDs take the form `wrkspc_...`). The role is given as `workspace_role`, for example `workspace_developer`. Those two fields make up the body of `POST /v1/organizations/service_accounts/{service_account_id}/workspaces`, the beta Claude API method known as Add Workspace To Service Account.